**Q: Does the Ruby SDK cover External Storage? And can I get notified by webhook if that storage fails?**

Yes to both, starting with Anthropic Ruby SDK 2.13.0, released 2026-11-23. That version added External Storage to the Admin API beta, so it arrived as a beta feature rather than a generally available one.

For notifications, 2.13.0 added webhook events for external storage failure and for external storage recovery, which lets you learn when storage fails and when it comes back. The release also added an error code to Message Batches creation, which is worth knowing if your Ruby code creates batches.